**What a weather or recipe widget needs in order to appear in Claude**

A person who asks Claude for a forecast or a recipe and expects a visual has a few conditions to check. Web search must be turned on, the device must be connected to the internet, and a poor connection can interfere with the result. The visual form also renders on web and desktop, not on mobile. These requirements belong to the data display widgets, the visuals in the Claude apps that show real-world weather and recipe data. Access itself is open, since every Claude user can get visual responses and interactive content.